**`secret_name` on an `environment_variable` vault credential**

`secret_name` is the name of the environment variable in an `environment_variable` credential, the type whose secret is substituted into an agent's outbound requests. It is set through the Claude API's beta endpoint `POST /v1/vaults/{vault_id}/credentials` and is immutable after creation. The name has 1 to 255 characters and matches `^[A-Z_][A-Z0-9_]*$`, so it uses uppercase letters, digits and underscores and does not start with a digit.

```json
{
  "auth": {
    "type": "environment_variable",
    "secret_name": "WEATHER_API_KEY",
    "secret_value": "YOUR_SECRET",
    "networking": { "type": "unrestricted" }
  }
}
```